**I've just inherited a LinkedIn ad account from a colleague and want a full review. My understanding is that the audit in the PaidSync.ai plugin looks at conversion tracking before anything else. Correct?**

Correct. The `linkedin-account-audit` skill in LinkedIn Ads Skills by PaidSync.ai, a Claude marketplace plugin, audits a LinkedIn Campaign Manager account end to end, and its description puts conversion tracking first. The audit also covers campaign groups and objectives, targeting and audience size, the Audience Network and Audience Expansion, and bid strategy. For an inherited account, you can run it on Campaign Manager exports or live through the bundled PaidSync connector.